**How to bring a Claude chat project into Claude Cowork**

These steps create a classic Cowork project, a workspace for related tasks, from a project you already have in Claude chat.

**Before you start.** Projects in Cowork require the latest version of Claude Desktop. Download it or update it at claude.com/download.

Look at your message box as well. If it no longer shows "Chat" and "Cowork" options, you have the new Claude experience, which combines chat and Cowork, and some of these steps may look different. That experience is available on Pro, Max, and Ultra plans. On Team and Enterprise plans, it's available where Chat and Cowork unified is turned on.

**Steps**

1. Find Projects in the left navigation panel.
2. Click the "+" button, or "New" if you see that instead. Three ways to create a project appear: "Start from scratch," which sets up a new folder with instructions and files; "Import from project"; and "Use an existing folder."
3. Select "Import from project."
4. Click into the "Search projects in Chat…" field. A drop-down lists your recent projects, and the same field searches all of your projects if the one you want isn't listed.
5. Select the chat project.
6. Give the new Cowork project a name and choose where on your computer to save it.
7. Click "Create." The files and instructions from the existing Claude project are transferred, and the new Cowork project is created.

Bulk upload isn't supported, so each import handles the single chat project you selected.